**Questions twenty minutes apart**

Arjun, a grant writer with some scripting skills, sends a long funding guideline to Claude through the Claude API. He asks a question, drafts for about twenty minutes, then asks another with the same guideline attached. He would like Claude's earlier work on the guideline to still be available when he returns.

Prompt caching stores the preprocessing Claude does on an input so that follow-up requests can reuse it. Its default lifetime is 5 minutes, refreshed by each reuse, and Arjun's pauses are longer than that.

The option that fits is the extended lifetime: the cache can be kept for 1 hour instead of 5 minutes. The trade-off is a higher cache-write price, which is the price of storing content in the cache. Arjun should weigh that against how often he will reuse the guideline within the hour.